**Which client settings win in the MCP Inspector**

When `--client-id`, `--client-secret` or `--client-metadata-url` appears on the MCP Inspector's command line, that value overrides the saved install-level client settings. Those saved settings cover the web callback path, the enterprise identity provider and the client metadata URL. Anyone who changes them in the **Client Settings** dialog of the Inspector's web client is editing one file on disk, `client.json`, located at `~/.mcp-inspector/storage/client.json`.